**`${VAR}` in the Claude apps gateway's `gateway.yaml`**

`${VAR}` is a reference that the Claude apps gateway resolves at boot to the value of the environment variable named `VAR`. If that variable is undefined, boot fails. The form suits container environment variables and AWS Secrets Manager via env injection. In this example, the gateway won't start unless `OIDC_CLIENT_SECRET` is defined:

```yaml
oidc:
  client_secret: ${OIDC_CLIENT_SECRET}
```